**"No response from API" after tuning two timeouts**

Wanting snappier recovery from stalled requests, a site reliability engineer named Luis tightened two Claude Code settings on the same afternoon for a team behind a Claude apps gateway. Soon a developer reported a turn that ended with the error "No response from API."

The first change was `CLAUDE_STREAM_FIRST_BYTE_TIMEOUT_MS`, the first-byte deadline that limits how long the first attempt of a streaming request waits for response headers (Claude Code v2.1.307 or later on the developer's machine). The second was a much lower `API_TIMEOUT_MS`.

The two interact. When you use the first-byte deadline, keep `API_TIMEOUT_MS` well above the body idle timeout. If it isn't, a single re-sent request that also goes unanswered can end the turn with that error. Luis leaves the first-byte deadline in place and raises `API_TIMEOUT_MS` until it is well above the body idle timeout.